**Update User Profile on Google Cloud (Anthropic managed)**

On Google Cloud (Anthropic managed), the Claude API's Update User Profile operation, which changes the record of an entity that a platform serves, is a POST to `claude.googleapis.com`. The URL includes the Google Cloud project, the `global` location and the profile ID. Authorization uses a bearer token printed by `gcloud`. The request below sets the account status to suspended:

```bash
curl https://claude.googleapis.com/v1/projects/$ANTHROPIC_GOOGLE_CLOUD_PROJECT/locations/global/claudeOrganization/invoke/v1/user_profiles/$USER_PROFILE_ID \
    -H 'Content-Type: application/json' \
    -H 'anthropic-version: 2026-10-21' \
    -H "Authorization: Bearer $(gcloud auth application-default print-access-token)" \
    -d '{
          "external_user_details": {
            "account_status": "suspended"
          }
        }'
```